An AWS KMS key that belongs to one of your customers is described to the Claude API with two levels of JSON. The key's full ARN and the provider name are nested one level down, while the ID of the customer's user profile stays at the outer level. In the body of Create External Key, the nested fields are `kms_arn` and `type`, their parent is `provider_config`, and the outer field is `user_profile_id`.

```json
{"provider_config": {"kms_arn": "arn:aws:kms:us-east-1:111122223333:key/abcd1234-5678-90ab-cdef-000011112222", "type": "aws"}, "user_profile_id": "uprof_01SDCCSbTxrXDpWc1phhtcfK"}
```